**Self-hosted Claude Managed Agents swaps echoed tokens for `[agent token removed]`, so an untrusted MCP server can't leak my agent's identity token back into the session. Right?**

That's too strong. The replacement catches a simple echo of the agent identity token (the short-lived JWT your server sends with MCP calls), for instance when an MCP tool's error message repeats it. It goes no further than that.

An MCP server remains able to place the token in a tool result after cutting it into pieces or encoding it differently. The model reads that result. Anyone with read access to the session's events can see it too, including the worker that runs the agent's shell and file tools. A holder can act as the agent at the token's audience until expiry, so send tokens only to MCP servers whose operator you trust.